CMEK, short for customer-managed key, is the key in your own AWS KMS, Google Cloud KMS or Azure Key Vault account that Anthropic uses to encrypt a Claude Platform workspace's data. Revoking or disabling it does not stop traffic at once. Provided the key has already taken effect on the workspace, requests may still succeed for up to an hour, and after that window requests to the workspace fail. Organizations can get CMEK through Enterprise Frontier Safeguards, which is in beta, or through Enterprise Data Controls.